A client's name can match more than one client, household or account, so Anthropic's Claude for Financial Advisors plugin tells Claude in the alts-brief skill that a name match alone is never grounds to proceed. With no CRM read in this skill, the check falls to the platform reads that Claude dispatches using the name as the advisor gave it. Claude is to list the candidates and ask which is intended once a read reports multiple candidates or another household, which it does by returning `IDENTITY MISMATCH`.